# Worked example: three ways an MCP Lead Maintainer vacancy plays out

SEP-2148, the MCP Contributor Ladder (a Final Process SEP created 2026-01-15), sets the succession rules for the Model Context Protocol's Lead Maintainers, the role with ultimate authority over the project. The cases below are hypothetical.

**Case 1: written notice, several Leads remain.** One Lead Maintainer resigns in writing, and that notice opens the succession process. The remaining Lead Maintainers select the successor by majority vote and keep governing in the meantime.

**Case 2: no notice is possible, one Lead remains.** A Lead Maintainer leaves and cannot provide notice. Succession begins when the remaining Lead Maintainer or the Core Maintainers determine that the person is unable to continue serving. The one remaining Lead Maintainer appoints the successor and governs until then.

**Case 3: no Lead remains.** The task passes to the Core Maintainers, who hold final authority over MCP's technical direction. They must appoint a successor by majority vote within 30 days. Two thresholds apply in this period and are easy to confuse: a majority picks the new Lead Maintainer, while the project itself operates by two-thirds vote of Core Maintainers until the appointment happens.

**What the successor takes on.** The new Lead Maintainer carries all Core Maintainer responsibilities, along with project-wide strategic direction, final authority on contested governance decisions, and the appointment and removal of Core Maintainers. In the ladder's approval rules, advancement to Core Maintainer is approved by Lead Maintainers. Approving a Community Moderator is a power shared with the level below, since it takes 1 Core Maintainer or Lead Maintainer.